**Which platforms support search results in both the Messages API and Managed Agents?**

*We plan to use `search_result` blocks in ordinary Messages API calls and in Claude Managed Agents. Where can we run both?*

Three platforms offer both: the Claude API, Claude Platform on AWS, and Claude Models on Google Cloud (Anthropic managed). On each, search results, the content blocks that supply your own documents with a source and title, are available through the Messages API and through Managed Agents, for all models.

Usage differs between the two APIs. The Messages API takes the blocks in a tool result or a user message. Managed Agents takes them only in tool results, requires `citations` on each block with `enabled` set to `true`, and returns `agent.message` events without citations.